**Turning retries off, or up, in the Anthropic Rust SDK**

*Want zero retries globally, but more on one important Claude call. Possible in Rust, or do I need two clients?*

`max_retries()` is available at both levels in the Anthropic Rust SDK (beta). On the client builder it sets the default for all requests, and a value of `0` disables retries. Chained onto an individual call before `.await`, it configures that request alone.

```rust
// Default for all requests: no retries
let client = ClientBuilder::from_env().max_retries(0).build()?;
// For this request: 5 retries
let message = client.messages().create(params).max_retries(5).await?;
```

In this snippet, `params` is the `MessageCreateParams` value for your important call. If you never call `max_retries()`, the SDK keeps its built-in behavior of retrying certain errors up to two times, or three attempts altogether.